A technical writer, Amara, edits a handbook and attaches two outside folders to her Claude Code session. She adds `../style-guide` first and `../translations` second:

```text
/add-dir ../style-guide
/add-dir ../translations
```

Each folder contains a skill named `proofread`, that is, a `.claude/skills/proofread/SKILL.md` file of instructions. Her own project has none by that name. She needs to know which one `/proofread` will run.

When two directories added outside the project hold a same-named skill, Claude Code decides by order. The plain name goes to the directory added first, in `--add-dir` or `/add-dir` order, so `/proofread` runs the one from `../style-guide`. The skill from `../translations` runs under a prefixed name of the form `/<prefix>:proofread`, which appears in the `/` menu and requires Claude Code v2.1.309 or later. Adding `../translations` first in a new session would give it the plain name.